**`@claude approvals rerun`**

`@claude approvals rerun` is the comment to post on a GitHub pull request whose **Claude Approvals** check hasn't updated after a fix to a refused policy file merges. Allow five minutes after the merge, then comment on each open pull request that still shows the old result:

```text
@claude approvals rerun
```

On a pull request from a fork, read the change first and add the latest commit's full SHA.